# Worked example: a launch environment for hosted Claude Code sessions

A team runs non-interactive Claude Code sessions on Linux, in auto mode, and follows them from a remote session list. It has five requirements and expresses four of them as exports in the launch environment:

```bash
export CLAUDE_CODE_ATTRIBUTION_PROJECT="<project UUID or ID>"
export CLAUDE_CODE_AUTO_MODE_MODEL="claude-sonnet-4-6"
export CLAUDE_CODE_AUTO_COMPACT_WINDOW="200k"
export CLAUDE_CODE_BASH_EDIT_DIFF="1"
```

1. **Usage goes to one claude.ai Project.** The first line names it. It beats `/project`, the `attributionProject` setting and the organization's default, is sent under the same conditions as that setting, and needs v2.1.305 or later.
2. **Classifier requests use a chosen model.** The second line sets the model for the classifier requests Claude Code sends in auto mode. It takes a full model ID and needs v2.1.302 or later. Claude Code ignores it in some cases.
3. **Compaction has a fixed window.** The auto-compact window is how full the context gets before compaction, given as `100000` tokens or more. The suffix in `200k` requires v2.1.304 or later.
4. **Bash changes are recorded.** The value `1` records the diff of files changed during a Bash command in every permission mode, overriding `bashEditDiffEnabled`. A `0` would turn it off. Both need v2.1.269 or later.
5. **The list shouldn't show "waiting" mid-work.** No export is needed on v2.1.269 or later, where the session keeps reporting running past turn end while a background agent or workflow run is live. Background shell commands such as a dev server don't hold that status. Earlier versions need `CLAUDE_CODE_BG_TASKS_REPORT_RUNNING=1`.

The highest minimum among these is v2.1.305, so that version or a later one satisfies all five.